**Leaving a partial tool call out of the next request**

When you build a follow-up Claude API request, omit any `tool_use` block that was never closed. Such a block has cut-short input and received no `content_block_stop`. It results from a call that ended unfinished while streaming under strict tool use, the schema enforcement enabled by `strict: true`. The stream that held it finishes with an `error` event, an early stop like `max_tokens`, or `stop_reason: "schema_enforcement_failed"`.